Monster stat blocks for a tabletop game companion come back from Claude Sonnet 5.5 as JSON. Now and then the app crashes while loading one: a long dragon entry stops mid-sentence, and another reply looks nothing like a stat block.

Structured outputs (`output_config.format` in the Claude API) make a response valid against its schema when it finishes normally, and these two did not. The `stop_reason` field tells them apart. A value of `"max_tokens"` means the token limit was reached, so the output may be incomplete; increase `max_tokens`. A value of `"refusal"` means Claude refused for safety reasons, and the output may not match the schema.

```python
if response.stop_reason == "max_tokens":
    print("Cut off: send again with a larger max_tokens")
elif response.stop_reason == "refusal":
    print("Refused: output may not match the schema")
```

This Python check belongs before any parsing.